A line in the system prompt reading "please do not browse the internet" is how a brewery's production-tracking team has tried to keep its code helper offline. The job is refactoring batch-record classes and has no use for outside pages. Claude Managed Agents has an explicit setting for this on the agent toolset, the bundle of tools attached to an agent. In the Java SDK's beta classes, one `addConfig` call per web tool disables it:

```java
var toolset = BetaManagedAgentsAgentToolset20260401Params.builder()
    .addConfig(BetaManagedAgentsWebFetchToolConfigParams.builder().enabled(false).build())
    .addConfig(BetaManagedAgentsWebSearchToolConfigParams.builder().enabled(false).build())
    .build();
```

The first entry covers `web_fetch` and the second covers `web_search`. The result is passed to `AgentCreateParams.builder().addTool(toolset)`. Passing `true` to `enabled` switches a tool on, which is appropriate only when the job as described needs the web; general-purpose or open-ended jobs keep both off.